A coding bootcamp runs an agent over each student's homework project on GitHub. The Java backend saved only the session ID for each run. Now the developer needs to change a setting on one mounted project and has no identifier for it.

Claude Managed Agents treats a mounted GitHub repository as a session resource with an ID of its own, and the session ID is enough to look it up. In the Java SDK, under `client.beta()`, she lists the session's resources and converts an entry to its GitHub repository form:

```java
var listed = client.beta().sessions().resources().list(session.id());
var repoResourceId = listed.data().get(0).asGitHubRepository().id();
```

`listed.data()` holds the entries, `get(0)` takes the first, and `asGitHubRepository()` converts it so that `.id()` can be read. That resource ID is the value that `client.beta().sessions().resources().update(...)` takes, for example when replacing the repository's authorization token.